**Q: My understanding is that Mid-Ohio Food Collective tries to do more than hand out food, and also links families to other kinds of help. Is that accurate?**

Yes. Anthropic's case study explains that a pantry visit is usually a symptom of something else, such as a lost shift, a medical bill or a rent increase, and that food alone does not fix it. So Mid-Ohio Food Collective works to connect households to housing, health and benefits support and to reduce how long they need charitable food assistance. Nick Davis, its Chief Innovation Officer, summarized the goal as "Right food, right time, right place, right service." He added that the right item has to reach the right person exactly when they need it, "so we can get them stabilized as fast as we can."